**Q: My MCP server answered `tools/call` with a task handle. What do I send to check on it?**

Send a `tasks/get` request. In SEP-2663, the Model Context Protocol (MCP) Tasks Extension proposal (created 2026-04-27, status Final), `tasks/get` is the JSON-RPC method for querying a task. Its `params` hold one field, `taskId`, a string that identifies the task. Use the `taskId` that the server returned when it created the task.

```json
{
  "jsonrpc": "2.0",
  "id": 2,
  "method": "tasks/get",
  "params": {
    "taskId": "786512e2-9e0d-44bd-8f29-789f320fe840"
  }
}
```

SEP-2663 is preserved as a historical record of the design as accepted, and it does not reflect protocol changes made after finalization. The current MCP specification and its changelog hold the authoritative requirements.